Hard-coded in a home-brewing companion is an allowlist of models permitted to save batch notes between chats. Each time the developer tries another model, for instance moving from `claude-sonnet-4-6` to `claude-sonnet-5-5`, she edits the list first and wonders whether it serves any purpose.

For availability, it does not. The notes are kept with Claude's memory tool, which persists files under `/memories` on storage that her application runs. On the Messages API the tool is Available for all models, so picking a different Claude model does not remove access to it.

The model does count in one respect, which is zero data retention (ZDR). The memory tool is ZDR eligible, but restrictions apply to Covered Models. A per-model check is relevant to that ZDR question only, not to whether `/v1/messages` requests can include the `memory` tool.